Kai Zhou, a staff software engineer at Nuro, started prototyping an internal stand-in for Claude Code's auto mode before that feature shipped. His hook sent each pending action to a small model, auto-approved the routine 90 percent of the time, and routed anything sensitive to Slack for a human to review. Engineers hated babysitting approval prompts, but skipping permissions outright was too dangerous to sanction from a company security and legal standpoint. When auto mode, which uses a classifier to block harmful-looking actions, shipped, Zhou shelved the side project, according to Anthropic's August 2026 account.